An internal dashboard at a code-review startup shows the size of each pull request before Claude reviews it. The figures come from `tiktoken`, left over from an earlier prototype, and they look suspiciously low, especially for large source files and for comments written in Japanese.

`tiktoken` is the cause. It is OpenAI's tokenizer, the component that splits text into tokens for OpenAI's models, and it should not be used to count Claude tokens. On typical text it undercounts them by about 15-20%, and on code or non-English input the shortfall is much larger. Those two harder cases are what this product handles all day.

The fix is to ask the Claude API itself through `POST /v1/messages/count_tokens`, passing the model ID used for the reviews. With the Anthropic Python SDK:

```python
from anthropic import Anthropic

client = Anthropic()
tokens = client.messages.count_tokens(
    model="claude-opus-5-6",
    messages=[{"role": "user", "content": diff_text}],
).input_tokens
```